Requests in Adaeze's Claude Enterprise organization are inspected through hooks that she manages as an Owner. The Primary Owner tells her the organization will leave the chat-only HIPAA configuration on Tuesday, and she wants to know whether inspection continues through the change.

It doesn't continue by itself. Moving from chat only to the unified HIPAA configuration turns inference hooks off, and requests aren't inspected while hooks are off. Earlier settings aren't restored automatically, so the organization should decide beforehand who turns the hooks back on right away.

An Owner restores them in Organization settings:

1. Open Data and privacy > Inference hooks.
2. Turn on hooks.
3. Turn on Enforce verdicts.

Adaeze takes the task and arranges to be available when the Primary Owner selects Apply.